So that no vendor is ranked above another, skills in Anthropic's small-business plugin are told to "name what is connected, and run on that." A ledger counts as a ledger and a CRM as a CRM, whichever company makes it. Labels such as default, primary, takes precedence, fallback vendor, alternate and lesser path are barred for tools of the same kind. This peer treatment of same-category connectors is the central rule of the plugin's `shared/connector-neutrality.md` file.